**`invite_id` path parameter of Delete Invite**

`invite_id` is the only path parameter of Delete Invite, the Claude API's beta organization endpoint for deleting a pending invite. It is a string that holds the ID of the Invite to delete, and it fills the last segment of `DELETE /v1/organizations/invites/{invite_id}`. An example of such an ID is `invite_015gWxCN9Hfg2QhZwTK7Mdeu`.